A private piano tutor lets Claude reply to parents from his Live account and send lesson invitations. He is curious whether those messages carry any sign that an assistant handled them.

For a personal Microsoft account connected through Claude's Microsoft 365 connector (Free, Pro, Max and Ultra plans), the answer depends on the item. Emails that Claude sends, forwards or drafts include a header identifying them as agent-initiated. Two things aren't tagged: drafts that Claude didn't create, and calendar invitations.

In his week, a reply that Claude drafts about a missed lesson includes the header, and so does a recital notice that Claude forwards. A draft he wrote himself isn't tagged, and neither is the calendar invitation Claude sends for next Tuesday's lesson. The lack of a tag on an invitation therefore says nothing about whether Claude sent it.